**How to declare Anthropic-defined tools in Go**

Anthropic-defined tools are tools such as web search or bash that Anthropic specifies, so you declare them with a ready-made struct. These steps apply to the Anthropic Go SDK for the Claude API.

1. **Find the struct.** Its name carries a version suffix and ends in `Param`, as in `WebSearchTool20260318Param` or `ToolBash20250124Param`.
2. **Leave it empty.** The `Name` and `Type` fields are `constant.*` types, and their zero value marshals to the right JSON. A bare `{}` literal is therefore enough for these structs.
3. **Wrap it.** The `Tools:` slice holds `anthropic.ToolUnionParam` values, so place a pointer to the struct in the matching `Of*` field.

```go
Tools: []anthropic.ToolUnionParam{
    {OfWebSearchTool20260318: &anthropic.WebSearchTool20260318Param{}},
    {OfBashTool20250124: &anthropic.ToolBash20250124Param{}},
    {OfTextEditor20250728: &anthropic.ToolTextEditor20250728Param{}},
    {OfCodeExecutionTool20260120: &anthropic.CodeExecutionTool20260120Param{}},
},
```

Field names and struct names do not always mirror each other. Bash pairs `OfBashTool20250124` with `ToolBash20250124Param`, and the text editor pairs `OfTextEditor20250728` with `ToolTextEditor20250728Param`.

4. **Set `Type` by hand for tool search.** The two tool-search params are the exception to step 2, because their `Type` is a string enum that you must fill in:

```go
regex := anthropic.ToolSearchToolRegex20251119Param{
    Type: anthropic.ToolSearchToolRegex20251119TypeToolSearchToolRegex20251119,
}
bm25 := anthropic.ToolSearchToolBm25_20251119Param{
    Type: anthropic.ToolSearchToolBm25_20251119TypeToolSearchToolBm25_20251119,
}
```

5. **Add your own tools through the same union.** A custom `ToolParam` named `t` enters the slice as `anthropic.ToolUnionParam{OfTool: &t}`, beside the Anthropic-defined entries.